**Recording and sharing a screen in Zoom Client View**

Turning recording on or off and making the record button visible are separate operations in the Zoom Meeting SDK Web Client View. The first uses `record` on the `ZoomMtg` singleton (`true` to start, `false` to stop), and the second uses `showRecordFunction`. To put a screen in front of the meeting, an app calls `startScreenShare` with an empty object. In Electron, a particular source can be shared by passing it to `shareSource`.

```javascript
// Start/stop recording
ZoomMtg.record({ record: true }); // or false

// Show/hide record button
ZoomMtg.showRecordFunction({ show: true });

// Share specific source (Electron)
ZoomMtg.shareSource({ source });
```